The written-consent skill of Anthropic's corporate-legal plugin (anthropics/claude-for-legal) follows a fixed workflow. It identifies the action and classifies it as routine or review-flag, the category for major one-off actions. A review-flag action gets an outside counsel warning, and the user must confirm before work continues. Next comes a search of the consents repository for the closest precedent; with no repository, the skill uses seed consents from the plugin's CLAUDE.md. It then drafts the consent in house format on that base. Three things come out: a consent draft, a signatory checklist and review prompts.